GSU stands for Generative Service Units, a unit of measurement on Google Cloud that Gunjan Patel of Palo Alto Networks praised in the company's Claude case study. He said, "Google has nailed the unit measurement with GSU (Generative Service Units). They're granular, usage-based, with flexible commitment periods and pricing structures." Together with provisioned throughput capabilities, these units let Palo Alto Networks scale its Claude implementation efficiently.